**File write errors in Subskill 2 of the Prior Authorization Review skill**

Subskill 2 (Decision & Notification) of the Prior Authorization Review skill, found in Anthropic's anthropics/healthcare GitHub repository, writes a decision record and a provider letter. When a write fails, it gives Claude three instructions. The first is to display an error in this form, where `[message]` is a placeholder:

```
Cannot write decision files - Error: [message]
```

Claude then suggests checking three things: that the output directories exist, the write permissions, and the disk space. Last, it asks the user whether to retry.